Anthropic's AI-native SDLC playbook says that the feedback loop, meaning the tests or other checks Claude runs on its own work, itself needs protecting. The reason is that an agent fixing code must not be able to weaken the check on that code. The playbook's first method is a hook, a deterministic control that runs on matching actions, which blocks edits to test files during a fix task. Its alternative is to check the diff in review and reject any change that touches a test.